Analytics Agent, Atlan's plugin in the Claude marketplace, carries the developer tier Verified. The marketplace explains the label this way: "Verified plugins come from developers whose identity Anthropic has verified." For Analytics Agent, the developer in question is Atlan, the maker named on the listing.